**Q: Our team keeps a shared git config file inside the repo and pulls it in with `include.path`. Could that be why Claude Code won't upload the repo for a cloud session?**

Yes. On macOS, Linux, and WSL, `claude --cloud` refuses to upload a local repository when your git configuration includes a file that sits inside the checkout, such as an `include.path` entry pointing into the repository. Move that file outside the working tree or remove the include, then retry.

A second refusal on the same platforms involves attributes. Claude Code won't upload when it can't follow a git setting that affects which attribute rules apply to your files, for example `core.attributesFile` set in an included config file. That refusal message names the setting and the fix.